**Ephemeral sessions (pattern 1) for a Claude Agent SDK agent**

Ephemeral sessions are pattern 1 among the deployment patterns in the Claude Agent SDK hosting guide: one prompt, one process, exit. The Claude Cookbook notebook "Hosting your agent", which deploys a Python research agent, maps this pattern to tier 1a, a variant of its Docker tier. No server is involved. You launch the agent's container from cron or from a queue worker, and any host will do.